**I figured deleting a resource from a Managed Agents session would give me an empty response. Is there actually a body to parse?**

There is. The Claude API's beta Delete Session Resource endpoint (`DELETE /v1/sessions/{session_id}/resources/{resource_id}`) returns a `BetaManagedAgentsDeleteSessionResource` object, which confirms that the deletion happened. It has three fields:

- `type`, with the value `"session_resource_deleted"`.
- `session_resource_id`, a string with the ID of the resource that was deleted.
- `id`, a deprecated string that always holds the same value as `session_resource_id`.

When you parse the JSON, read `session_resource_id` to learn which resource was removed and leave `id` alone, given its deprecation.